**Saying "not yet" or "no" in an owner's name**

An honest admission that an answer must wait is better than a confident answer that is wrong, so Claude is told to draft a holding reply like this one:

```
Hi Ellen,
Need to check the unit specs before I answer that properly. Back to you
tomorrow.
Thanks, Ray
```

Small markets remember both a refusal and a referral, so a reply turning down work should be brief, honest, and point the customer elsewhere when that is possible. Both patterns belong to the inbox-manager skill in Anthropic's Small Business plugin.